Leon, a real estate agent, finished a trial of a Claude plugin and removed it. Later he noticed that the connector that came with it was still connected, and he assumed the removal had failed.

The removal worked as designed. A plugin can package skills together with a connector, and taking away such a plugin in Claude does not disconnect its connector. Cleaning up fully takes two actions: remove the plugin, then disconnect the connector separately.

To track the connector down, Leon can click "Plugins" in the sidebar and narrow the list with the quick filter for connectors. That unified Plugins page is available now on Free, Pro, Max, and Ultra plans, begins reaching Team plans on November 30, 2026, and arrives on Enterprise plans in the following weeks.